`eager_input_streaming` is a field on a tool definition in the Claude API. Setting it to `true` stops the API from buffering and validating each of that tool's input parameters before streaming it, so `input_json_delta` fragments arrive as they are generated. The field is available for all models on six platforms: the Claude API, Claude Platform on AWS, Claude Models on Google Cloud (Anthropic managed), Amazon Bedrock, Vertex AI, and Microsoft Foundry. Some older Amazon Bedrock deployments (Opus 4.5 / 4.6, Sonnet 4.0 / 4.5, Haiku 4.5) have returned a 400 on it.